**My team lives in the OpenAI Agents SDK's built-in tracing dashboard. How will we see what the agent is doing after we switch to the Claude Agent SDK? We already run Datadog for everything else.**

You can send the telemetry to the stack that you already have. In place of a built-in tracing dashboard, the Claude Agent SDK is native to OpenTelemetry (OTel for short), and its export plugs into an existing observability stack such as Grafana, Datadog or Honeycomb. For your team, the migration step is wiring the SDK's OpenTelemetry export to Datadog, so the agent is observed in the same place as your other services.